Pricing for Claude Mythos 5.2, which only verified organizations can use, is quoted per million tokens (MTok): $8 for input and $40 for output. Claude Fable 5.2 is charged at exactly these rates too. Requests sent through the Batch API receive a 50% discount that applies to input and output alike, which works out to $4 / MTok for input and $20 / MTok for output.